`aws sts get-caller-identity` reports which AWS account and role you're signed in as.

```bash
aws sts get-caller-identity
```

In its output, `Account` is the ID of your AWS account, and `Arn` is AWS's full name for your role, which should include the role name you picked. The check matters for Claude in Amazon Bedrock because usage goes on the AWS bill. If either value is wrong, run `aws configure sso` again and choose the right account and role.